**Screenshots with `computer_toolset_20260801` and `browser_toolset_20260801`**

`computer_toolset_20260801` and `browser_toolset_20260801`, for computer use and browser use in the Claude API, reject a screenshot over the model's image limits when it is returned as a `tool_result`. The screenshot is not resized. Earlier computer tool versions downscale it like any other image. In both cases, resize the screenshot first and then scale Claude's coordinates back to the screen. The limits are 2576 px and 4784 visual tokens for Claude 4.7 and later models, and 1568 px and 1568 visual tokens for other models.